**Moving from cURL to the TypeScript SDK: keep my hand-written headers?**

Q: My cURL scripts for Enterprise Frontier Safeguards customer-owned storage set the bearer token, version, and beta headers manually. After porting to TypeScript, how much of that do I still write?

A: Very little. The TypeScript SDK, like Anthropic's other SDKs and the `ant` CLI, attaches your credential and the `anthropic-version` header on its own. On External Storage requests it also adds `anthropic-beta: efs-2026-10-01`, the beta header for Enterprise Frontier Safeguards (EFS). An External Storage is Anthropic's record of your bucket, not the bucket itself.

One case stays manual. Workspace requests that set `inference_data_privacy`, such as attach and detach, don't get the beta header automatically. Pass `efs-2026-10-01` to the SDK for those, or use `--beta` with `ant`.